**Getting an Unreal project into a Zoom meeting**

To join or start a Zoom meeting from Unreal, a developer first initializes the SDK context of the wrapper, which is the Unreal-side layer over the Meeting SDK. Authentication follows, using a short-lived token or signature that the backend supplies. The third move is to trigger the join or start through the wrapper's API, and the fourth is to bind the wrapper's event callbacks ahead of any meeting controls that users interact with. This four-step order is the Join/Start Sequence in `join-start-pattern.md`, the Unreal example of the partner-built Zoom plugin's Meeting SDK skill in anthropics/knowledge-work-plugins.